On Monday morning, the director of a local museum has a board meeting and three questions about the website: how many people are visiting, which pages draw the most attention, and whether interest has been rising or falling.

Because the museum's site is built on Webflow, she can put those questions to Claude. The Webflow plugin for Claude includes a capability that its Claude marketplace listing calls "Analyze and measure." A user asks about traffic, top pages and engagement over time, and gets the answer in conversation. She could type, "What are our top pages, and how has engagement changed over time?" and read the reply in the same chat. The connection is Webflow MCP, which links Claude directly to Webflow and works from the data already in the site.